Sitelas, a plugin in the Claude marketplace, starts its work from a description that the user gives of the site they want. According to its listing, Sitelas then designs the site, writes it and hosts it. Publishing is the one step that the listing ties to a condition: Sitelas publishes the site on the user's approval. The user's part at this stage is therefore to describe the site and to approve its publication.